**Total beginner. I asked Claude through the API to save meeting notes to `notes.txt`. It wrote nice notes but no file appeared. What did I miss?**

You need a tool. Writing a file is an action with a side effect, like sending an email or updating a record. Claude can describe such actions in text, but only a tool can perform them, because the model never runs anything on its own.

Give Claude a file-writing tool in your request's `tools` array, either one you define or Anthropic's `text_editor` schema. Claude then replies with a `tool_use` block naming the tool and its arguments. Your application does the actual write and reports back with a `tool_result` block. Both options are client-executed, so the file is created by your code.